A developer has finished raising the quality score of a Claude-powered app with `/claude-api hillclimb` and still cares about what the app spends. Reading more eval failures is a different starting point from asking where the money goes. The eval keeps a role, as the check that quality holds while spending is addressed. For a climb whose goal was neither cost nor latency, the workflow to turn to next is `/claude-api cost-optimize`.